A declared time configuration is only a claim until data backs it up. To test it, Claude is told to locate a single event that two systems both recorded, put the two timestamps in one zone by applying the clock declarations gathered in Part 1 of the interview, and see whether they agree to within the recording granularity of those systems. The observed skew is reported even when it is zero, since zero confirms the configuration. This four-step procedure is the offset self-check, Part 3 and the stated point of the Claude for Manufacturing time interview.